Recommendations from an expert network can leave some deserving people unseen, and one nonprofit's team knew it might be overlooking innovators who would benefit from a fellowship. A shortage of time and resources kept it from searching more widely. Anthropic's case study describes this as the situation before the nonprofit chose Anthropic for foundation models; the organization is Brian Impact Foundation.